**Q: Quick check for a feature inventory: HIPAA status of Claude's mid-conversation system messages?**

They are HIPAA eligible. Mid-conversation system messages let you append a message with `role: "system"` to the `messages` array of a Messages API request, so a new instruction applies from that point without an edit to the top-level `system` field. The applicable endpoint is `/v1/messages` with `role: "system"` messages.

Your inventory may also have a column for zero data retention (ZDR). The feature is eligible there as well, and that ZDR status carries the note that restrictions apply to Covered Models. The feature itself is available on select models, including Claude Sonnet 5.5 and Claude Haiku 5.5.